# How to bring up a self-hosted sandbox poller demo from claude-quickstarts

These steps set up a poller demo such as `docker/` in `managed-agents/self-hosted-sandboxes/` of anthropics/claude-quickstarts, where your own host picks up Managed Agents sessions and runs them in sandboxes.

**1. Check the host.** Confirm that `docker version` works for your user, that `ant --version` reports 2.0 or later, and that `jq` is on PATH. For authentication, either `ant auth status` shows a login or you export `ANTHROPIC_API_KEY`, since the `ant` CLI does not load `.env` by itself. The Python SDK runs only inside the `docker-memory/` image. The `openshell/` and `archil/` demos have further requirements.

**2. Create the resources** from the demo's own directory:

```
ant apply --dry-run .
ant apply --yes .
```

The dry run is optional and shows the plan. The second command reads `agents/*.md`, `environments/*.yaml` and `memory_stores/*.yaml`, then writes the resulting IDs to `./claude-lock.json`. The `--yes` flag gets past the confirmation prompt when no terminal is available.

**3. Mint the environment key** in the Console: open Environments, pick the environment that `ant apply` just created, and go to Keys. Run `cp .env.example .env` and add `ANTHROPIC_ENVIRONMENT_KEY=...` there, noting that the example line is commented out. The key should never be echoed or logged.

**4. Start the sandbox side** with `./start.sh` and leave it running. It builds the image first, and healthy output finishes with `polling env=env_...`. In `openshell/` the script quits before building if no gateway answers.

**5. Create a session** in a second terminal, using the full `ant beta:sessions create ... --initial-event ...` command from the demo's README with IDs taken from `claude-lock.json`. For `docker-memory/`, that command also carries `--resource "{type: memory_store, ...}"`.